**Q: I take it the dd-checklist skill is generic, and that I'd have to request industry items like payor mix myself for a healthcare target?**

No. The `dd-checklist` skill, in the private-equity plugin of Anthropic's anthropics/financial-services repository, tells Claude to add relevant items automatically based on the target's sector. It names additions for five sectors:

- **Software/SaaS**: ARR (annual recurring revenue) quality, cohort analysis, hosting costs, SOC2
- **Healthcare**: regulatory approvals, reimbursement risk, payor mix
- **Industrial**: equipment condition, environmental remediation, safety record
- **Financial services**: regulatory capital, compliance history, credit quality
- **Consumer**: brand health, channel mix, seasonality, inventory management

For a healthcare target, payor mix is already among the listed additions.